A network engineer, Owen, receives a request from the accounting software team: Claude Code starts fine at home but refuses to start in the office, reporting `the reply came from a network proxy, not Anthropic`. They want to know exactly what to unblock.

Their organization requires its settings to load before a Claude Code session can start. For this cause, and for `could not connect`, the user first checks the network connection. On a corporate network, IT allows HTTPS to two addresses:

```text
api.anthropic.com/api/claude_code/policy_limits
api.anthropic.com/api/claude_code/settings
```

Once Owen has allowed both, a developer waiting in the `Claude Code can't start this session yet` dialog selects **Retry now**. Someone who ran a non-interactive command, which exits instead of waiting, runs that command again.